# Design note: the order of checks in a channel's inbound path

A Claude Code channel is an MCP server whose calls to `mcp.notification()` place text in a session. Everything that filters input therefore belongs above that call. This note covers a TypeScript channel with a local HTTP port. Channels are in research preview and need explicit enabling in Team and Enterprise organizations.

**The bind address is only a partial barrier.** Listening on `127.0.0.1` shuts out other machines. It doesn't shut out a web page open in a browser on the same computer, which can still send requests to the port.

**First check: `Host` and `Origin`.** A browser adds `Origin` when it makes a POST or a cross-site read. A DNS rebinding attack leaves a `Host` value that isn't local. Refusing either case with 403 closes the browser path.

**Second check: the method.** In the two-way webhook design, `GET /events` streams replies, and every other non-POST request ends in a 405 without reaching Claude.

```ts
const local = /^(localhost|127\.0\.0\.1)(:\d+)?$/i.test(req.headers.get('host') ?? '')
if (!local || req.headers.has('origin')) return new Response('forbidden', { status: 403 })

// ... GET /events is handled here ...

if (req.method !== 'POST') return new Response('POST only', { status: 405 })
```

A POST that survives is numbered with `String(nextId++)` as its `chat_id` and emitted as `notifications/claude/channel`, with the body as `content` and `chat_id`, `path` and `method` in `meta`.

**Additional check for chat platforms and public endpoints: the sender.** The checks above say nothing about who wrote a message. Compare the sender with an allowlist, loaded from `access.json` or an equivalent by your own `loadAllowlist()`, and discard misses silently before emitting:

```ts
const allowed = new Set(loadAllowlist())

if (!allowed.has(message.from.id)) {
  return
}
```